# Deciding whether a request calls for a TestDino audit

The `testdino-audit` skill belongs to the TestDino plugin in the anthropics/claude-plugins-community GitHub repository. TestDino connects Playwright, CI/CD and AI coding agents to a team's test data through the TestDino MCP server, and this skill sends audits through the audit tools that the server exposes. Its scope is narrow, and three questions settle what the skill tells Claude to do.

**1. Did the user explicitly ask for a TestDino audit?**
If the request is for a generic code review or a generic audit, the answer is no. Claude is told to carry out a normal review in chat and to leave the TestDino audit flow unused.

**2. Is the target Playwright automated test code?**
A user may name TestDino while pointing at code that is not Playwright code. In that case the skill has Claude explain that the TestDino audit flow is for Playwright automated tests and then offer a normal review instead. The audit tools come into play only when both conditions hold: an explicit TestDino audit request and a Playwright target.

**3. Which audit tools does the server expose?**

- When `get_audit_report` and `submit_audit_report` are available, Claude should prefer them. They are the current tools, split into a pair.
- When the legacy `test_audit` tool is the only audit tool available, Claude should use it. It takes an `action` parameter.
- A tool that is missing from the available tool list must not be invented.